**Fill in the blanks: streaming code for the Claude API in Go**

Each gap below hides one identifier from the Go SDK. The answers follow.

*Part A: a plain stream collected into one message.*

```go
params := anthropic.___1___{
    Model:     "claude-opus-5-6",
    MaxTokens: 64000,
    Messages: []anthropic.MessageParam{
        anthropic.___2___(anthropic.NewTextBlock("Write a haiku")),
    },
}
stream := client.Messages.NewStreaming(ctx, params)
defer stream.Close()
message := anthropic.Message{}
for stream.Next() {
    if err := message.___3___(stream.Current()); err != nil { log.Fatal(err) }
}
if err := stream.___4___(); err != nil { log.Fatal(err) }
```

*Part B: consuming `runner`, a streaming tool runner (beta) made by `client.Beta.Messages.NewToolRunnerStreaming`.*

```go
for events, err := range runner.___5___(ctx) {
    if err != nil { log.Fatal(err) }
    for event, err := range events {
        if err != nil { log.Fatal(err) }
        fmt.Print(event.___6___.Text)
    }
}
message := runner.___7___()
```

**Answers**

1. `MessageNewParams`. A minimal request fills `Model` with a plain string, then `MaxTokens` and `Messages`.
2. `NewUserMessage`. It wraps the text block as the user's turn.
3. `Accumulate`. The error that it returns is examined on every iteration.
4. `Err`. This second check runs once the `for stream.Next()` loop has ended, and accumulation code needs both checks.
5. `AllStreaming`. The outer loop receives `events` and an error, the inner loop receives each `event` and an error, and both errors are tested.
6. `Delta`. The runner's loop prints `event.Delta.Text` without a type switch, because the value is empty for any event that is not a text delta. A plain `client.Messages.NewStreaming` loop that prints text works differently and type-switches down to `anthropic.TextDelta`.
7. `LastMessage`. It is called after both loops have finished.